**Q: I evaluate models for document-heavy products. Which Claude strengths did Eve Legal single out for injury cases?**

Matt Noe, Co-founder and Chief Product Officer of the plaintiff-law platform Eve Legal, pointed to two in Anthropic's case study, written when Claude Opus 4.8 was Eve's production default for its most complex work. He named Claude's temporal reasoning as the standout. Injury cases hinge on timelines, so a model has to reason precisely about when treatments happened and in what order. The second strength concerns accuracy across enormous records. "Faithfulness and grounding on long documents is another dimension where we measure models, and Claude always stands at the top," Noe said. Both assessments are Eve's own.